While building a patient portal, a front-end developer wants Claude to click through the app on her screen, open pages in a browser, and show the running site beside her code in Claude Desktop.

Only the last wish is met. Her Claude Enterprise organization has the HIPAA configuration applied, which brings local Claude Code and Cowork under its Business Associate Agreement (BAA) with Anthropic. With it applied, four features are not available: computer use (where Claude controls the screen), the built-in browser in Cowork and the Code tab, screenshot capture into Cowork, and Developer mode in Claude Desktop. An Owner has no setting to turn them on.

The Code tab's Preview pane still opens local development servers, so she can start the portal on her machine and view it there.